**Knowing when Zoom transcription is actually running**

Whether captions are running is decided by the status callback, not by the start call, in the partner-built Zoom plugin's Windows Video SDK example from Anthropic's knowledge-work-plugins repository. Success from `startLiveTranscription()` does not mark transcription as active; only `ZoomVideoSDKLiveTranscription_Status_Start` does. Two events mark it inactive: a successful `stopLiveTranscription()` and the stop status shown below. A third status, `ZoomVideoSDKLiveTranscription_Status_Connecting`, is handled as well.

```cpp
case ZoomVideoSDKLiveTranscription_Status_Stop:
    std::cout << "Transcription stopped" << std::endl;
    m_isTranscribing = false;
    break;
```

The member that tracks this state is `m_isTranscribing`.